**When did those Consumer Terms changes from Anthropic kick in?**

They took effect on April 15, 2024. Anthropic described them in a Claude Help Center article titled "Terms of Service Updates," which summarized what changed in its Consumer Terms of Service as of that date. The summary covered four areas: a reorganized and simplified text, a revised definition of "Providers," clearer language about software updates, and clearer language about open source software. The article was a summary only, and Anthropic encouraged users to read the updated Terms of Service in full.